**Q: I read that a sentence is the smallest thing Claude can ever cite. Is that a hard limit of the API?**

That rule describes plain text documents, which the Claude API citations feature splits into sentences automatically. Custom content documents work differently: you define your own chunks, of any size, and so you control the minimum citation unit.

Each chunk is a text block in the `content` list of the document's `source`. In Python:

```python
document = {
    "type": "document",
    "source": {"type": "content", "content": [
        {"type": "text", "text": "First chunk."},
        {"type": "text", "text": "Second chunk, as long or short as you like."},
    ]},
    "title": "My Document",
    "citations": {"enabled": True},
}
```

Citations from this kind of document use the content block location format. The citations feature is supported on all current Claude models.